Claude Code cloud sessions and cloud scheduled tasks run in a sandboxed VM. Outbound traffic through the session's network is filtered to the cloud environment's allowlist, and in cloud sessions a proxy enforces that network policy. A host-not-allowed error there is therefore not a client-side network problem. If you see a TLS certificate that differs from the destination's real one, the proxy terminated the connection rather than the destination. The policy doesn't affect local CLI sessions.